Broad Amazon S3 and AWS KMS permissions granted to a colleague also apply to Sealed Safety Data stored in the same AWS account. That colleague could open Transcripts and Safety Case files, remove files, or sever Anthropic's access, and so could anyone able to create IAM roles there. Keep this exposure in mind whenever other teams work in, or several buckets share, the account used for customer-owned storage in the Enterprise Frontier Safeguards beta.